A chess-analysis plug-in shows headings for Claude's reasoning while it studies a position. Users supply their own API keys, and one reports a 400 error on every request while the others see none.

The headings come from thinking titles, requested with `display: "titles"` on `/v1/messages` together with the `thinking-display-titles-2026-12-01` beta header. In the Claude Messages API, thinking titles are eligible for zero data retention (Legacy ZDR and the beta EFS ZDR) but not for HIPAA readiness. Here the API enforces the limit: a request from a HIPAA-enabled organization that sends the header returns a 400 error.

If the failing key belongs to such an organization, the plug-in should leave out the header and the titles setting for that user. Thinking itself (`thinking`) is eligible for both ZDR and HIPAA readiness and can stay on.